The usage counter in a museum group's internal portal says that a shared Claude configuration serves twelve exhibition channels in Slack. Four of those channels had Claude removed months ago. The counter adds one for each attach event and subtracts one for each detach event.

The shared configuration is a Claude Tag Bundle, and the counter misses one rule of the Activity Feed. Removing a channel also detaches its Bundles, but no `ccr_agent_proxy_profile_unbound` event is recorded for each of them. The removal shows up as `ccr_agent_deleted`.

The fix is to treat `ccr_agent_deleted` as detaching every Bundle from that channel. The portal takes the agent ID in the event's `agent_id`, finds the attachments whose `ccr_agent_proxy_profile_bound` event had the same ID in `scope_id`, and drops them. The Claude Tag API is in beta and serves Claude Enterprise organizations only.